**Comparison: team-by-team specialists and the single agent loop**

Anthropic's Claude Platform article on folding subagents into the main agent loop, dated October 22, 2026, contrasts two ways for a large organization to build one agent. Subagents are agents with their own context window, tools, and instructions, run by a coordinator.

| | Team-by-team specialists | Single agent loop |
|---|---|---|
| Structure | Each team builds an agent for its capability, and a central platform team builds an orchestrator above them (orchestrator-subagent, or one agent with specific agents exposed as MCP tools). | One agent keeps the context from several tasks in its main context window. |
| Information flow | Details are often lost between agents. | The agent sees each earlier result and can connect them, with fewer lossy handoffs. |
| System prompt | Every team adds a sentence, creating a "Frankenprompt" of conflicting rules with no consistent voice. | One central team owns it. |
| Evals | Overly localized, with no owner for the whole set; leadership decides on watered-down scores. | The central team vets every new eval and tool before it ships. |

The left column also brings added latency and sprawl, meaning hundreds of overlapping subagents without enforced standards or a specific owner. Anthropic sees Conway's law here: the architecture mirrors the org chart.

For longer-running agents, Anthropic argues that shared context gives richer outputs and better insights than summaries from subagents. The price is discipline in managing the system prompt, writing skill and tool descriptions that trigger at the right times, and handling context windows, memory, and note-taking deliberately. A small central team iterates quickly and lowers coordination cost.

Teams that stay multi-agent are advised to begin with the simplest workable pattern, such as generator-verifier or orchestrator-subagent, and divide by context. Independent research paths, cleanly interfaced components, and black-box verification need little from the wider system and can return compact results, while splitting by problem type produces a fidelity-degrading "telephone game."